An operations director at a machine shop asked for one thing, job costs from the ERP. Once the work is under way, she suggests pulling in customers, payables and inventory too, in case they prove useful someday.

The custom-connector skill in the Claude for Manufacturing plugin tells Claude to hold the line. Earlier in its workflow, Step 2 scopes the need, on the view that "Connect our ERP" is unbuildable while one data flow is buildable. Step 7 then limits the build to the entities that Step 2 defined and nothing more.

Three reasons support the limit. The skill holds that a narrow connector is easier to secure, easier to reason about, and far less likely to break on a vendor update. For this shop, the build covers the entities scoped for job costs and leaves the extra areas out.